**Q: São Paulo and Mumbai: what endpoint options do I get there for Claude's Messages API on Amazon Bedrock?**

Global only, in both. For the Messages API on Claude in Amazon Bedrock, ten regions offer the global endpoint type and nothing else, so they have no US, EU, JP, or AU inference profile and no "In-region only" direct routing:

`af-south-1` (Cape Town), `ap-northeast-2` (Seoul), `ap-south-1` (Mumbai), `ap-south-2` (Hyderabad), `ap-southeast-1` (Singapore), `ap-southeast-3` (Jakarta), `ca-west-1` (Calgary), `il-central-1` (Tel Aviv), `me-central-1` (UAE), and `sa-east-1` (São Paulo).

A global endpoint routes requests dynamically across all available regions for maximum availability, so it doesn't resolve to the one region you chose. It carries no pricing premium.